**Is the Claude Tunnels API stable enough to assume a deprecation window?**

*We're wiring tunnel cleanup into our automation with the Archive Tunnel endpoint. I figured any breaking change would come with a deprecation period first. Safe assumption?*

No, that assumption doesn't hold here. The Claude Tunnels API, which manages MCP tunnels and includes Archive Tunnel (`POST /v1/tunnels/{tunnel_id}/archive`), is in research preview. It may change without a deprecation period, so automation built on it could need updates with no transition time. You can still call it today, provided that each request carries the `anthropic-beta: mcp-tunnels-2026-06-22` header. Keeping your tunnel calls together in one small module makes them quicker to adjust if the API changes.